**Q: I supervise a law school clinic and I'm about to set up the legal-clinic plugin. When the setup interview ends, am I just left staring at a prompt?**

No. The cold-start-interview skill, part of the legal-clinic plugin in Anthropic's claude-for-legal GitHub repository, tells Claude to ask "Want to see what I can help with?" once it has written your practice profile, the configuration file describing your clinic. If you say yes, you get a specific list of what the plugin does best, each item with a command to try. The offer targets two problems together: a supervisor who doesn't know what to do first, and one who doesn't know what the plugin can do. Claude is told to skip the offer if you already named a concrete first task during the interview.